**My team is building an agent with Claude Managed Agents on Amazon Bedrock, and we'd love for it to look at charts that users hand it. Is that possible there, or are images a Messages API thing only?**

Your agent can look at those charts. Vision works through Claude Managed Agents on Amazon Bedrock for all Claude models, and it's always on, so nothing needs enabling first.

The condition is how the image is supplied: Managed Agents on Bedrock accepts base64 sources only. Encode each chart as base64 and send the data itself. A URL to a hosted image or a Files API `file_id` won't serve as the source on this platform. Bedrock's Messages API has the same base64-only rule.